A hotel chain's IT group builds a changelog for its staff plugins. Readers want to distinguish "new files were uploaded" from "staff now get a different version" and from "the plugin is gone."

For Claude Enterprise organizations, the Compliance API Activity Feed records these as three separate events:

| Event | What happened |
| --- | --- |
| `claude_plugin_updated` | An existing plugin received a newly uploaded version. |
| `claude_plugin_served_version_updated` | The version members are served changed. |
| `claude_plugin_deleted` | A plugin was deleted on its own, through the Plugins API or in claude.ai. |

The changelog can map each event to its own entry type, showing rollbacks and promotions from the second row. The deletion event covers individual deletions only. A plugin removed together with its marketplace produces no `claude_plugin_deleted` event.